Claude Desktop shows a notice in an SSH remote session when the features that need SFTP are off, and two of its wordings concern the SFTP service itself. If the second sentence says "turn on SFTP", enable `Subsystem sftp` in the server's `sshd_config` and reload the SSH server. If it says "see why SFTP doesn't start", open a terminal on the device, run `sftp` with the same host to see what stops it, and fix that on the host. Afterward, the user quits and reopens Claude Desktop and starts a new session.